Whether a customer might see parts of your prompts, and who is affected when an encryption key or safety data bucket fails, both follow from one decision: who holds that key and bucket. You face the decision when you serve Claude to customers and offer them Enterprise Frontier Safeguards (EFS), which is in beta for customer traffic. Anthropic's recommendation is to keep both yourself. The exception is a customer who needs a bucket and key of their own.